A recipe app turned on prompt caching, the Claude API feature controlled with `cache_control`, for its large ingredient guide. After a deploy, the expected savings disappeared. The developer has been dumping request bodies to files and comparing them by eye, hunting for whatever changed.

Claude Platform has a feature for this question: cache diagnostics, which is for finding out why a request missed the prompt cache. Its page explains how to do so and is the place to check for any beta header the feature needs:

```bash
curl https://platform.claude.com/docs/en/build-with-claude/cache-diagnostics.md
```

The two features divide the work. Cache diagnostics deals with the reason for a particular miss. The prompt caching page describes what invalidates the cache and how concurrent-request timing plays in, which helps the developer interpret the cause and fix the request.